# Worked example: a thinking budget on Claude Haiku 4.5

A developer wants Claude Haiku 4.5 (`claude-haiku-4-5-20251001`) to think before answering a planning question through the Claude Messages API. This model doesn't think unless the request sets `thinking`, and its only mechanism is manual extended thinking, the legacy mode configured with `type: "enabled"` and `budget_tokens`. Two other models share that restriction: Claude Opus 4.5 (`claude-opus-4-5-20251101`), which is deprecated on Anthropic-operated platforms, and Claude Sonnet 4.5, which is retired except on Amazon Bedrock (`bedrock-runtime`).

The developer picks a `max_tokens` of 16000 and a budget of 10000 in the Anthropic Python SDK:

```python
import anthropic

client = anthropic.Anthropic()

response = client.messages.create(
    model="claude-haiku-4-5-20251001",
    max_tokens=16000,
    thinking={"type": "enabled", "budget_tokens": 10000, "display": "summarized"},
    messages=[{"role": "user", "content": "Plan a no-downtime move of a 2 TB orders table."}],
)
```

The numbers satisfy the rule that `budget_tokens` stays below `max_tokens`, which leaves space for the answer. A budget of 16000 would break the rule. The exception is interleaved thinking, which this request doesn't use.

The value 10000 is a target for Claude Haiku 4.5's thinking and isn't enforced as a strict cap. It is also measured against the full thinking, so counting the tokens in the returned summary does not show how the budget was used.

The `display` field works with `type: "enabled"` just as it does with `type: "adaptive"`. Here `"summarized"` fills each `thinking` block's `thinking` field with a summary. That is already the default on Claude 4.6 and earlier models, so the line only makes the choice explicit. Changing it to `"omitted"` would return the block with that field empty, and the block would still be passed back.